People, terms and projects are split between a short working-memory file and a larger storage directory, but a user's preferences are kept in one place only. Every preference goes into the Preferences section of CLAUDE.md, and the `memory/` directory has no entry for them. That arrangement is set by the memory-management skill of the productivity plugin, which Anthropic publishes in its GitHub repository anthropics/knowledge-work-plugins.